**If a field in our ERP is labelled as a cost, I assume Claude for Manufacturing will trust it for quoting. Right?**

Not without a check. The plugin's `onboarding` skill instructs Claude to confirm that a cost field really contains a cost. The test compares it with the latest sales order price: when the two match on every item, the field is holding a price, and a quote built from it would have zero margin. In that case Claude is to say so and not record the field as a cost basis. The same Claude for Manufacturing instructions cover blank fields, too: one that is empty on every item gets recorded as empty rather than as missing.